**This is my first video app. Before I start with Zoom's Video SDK on iOS, I assume I'll need some kind of server as well as the app itself. Is that correct, and is anything else required?**

You're correct about the server. The iOS Video SDK skill in the Zoom plugin for Claude, part of Anthropic's knowledge-work-plugins repository, lists three prerequisites for a Zoom Video SDK iOS app. One is a backend service for token generation, which produces the short-lived token that the app uses to join a session. Another is an iOS project with Video SDK binary integration, so the SDK has to be added to your project. The third is permissions handling for the camera and mic.